A pest control scheduling company reaches Claude from Java through a provider that lacks server-side support for handing a refused request to another model. When a request is refused it simply stops, and the developer is about to write her own detect-and-resend wrapper.

Refusal fallbacks come in two forms. The server-side form, which new Claude Fable 5.2 (`claude-fable-5-2`) code should include by default, is the `fallbacks` parameter on the beta messages call with the beta header `server-side-fallback-2026-07-01`. For providers without server-side support, the Claude Java SDK offers a client-side alternative, `BetaRefusalFallbackInterceptor`. That class matches her situation, because the fallback handling runs on the client and does not rely on the provider.

The Java SDK repository includes an example of the interceptor, `FallbacksExample.java`, in its `anthropic-java-example` project, which she can follow before writing any wrapper of her own.